**Planning a 300-slide deck review**

Three hundred slides exported as WebP are in an accepted format, alongside JPEG, PNG, and GIF. They exceed the 20 per turn allowed on claude.ai and the 100 per API request allowed for models with a 200k-token context window, but fit the 600 allowed for other models. Passing 20 images triggers a stricter dimension limit per image, and both per-image and total size limits still apply. These rules are the request limits of Claude vision.